**Q: I thought the native build of Claude Code couldn't use SSE MCP servers. And why does my custom ripgrep config seem to be ignored?**

Claude Code 2.0.30, released on October 30, 2025, explains both. That version enabled SSE MCP servers on the native build, so your belief describes the state before that date. The same release removed support for custom ripgrep configuration, which means the ignored config is intentional. Removing it resolved an issue in which Search returned no results and config discovery failed. If you saw empty Search results on an older version while using a custom ripgrep configuration, 2.0.30 is the release that addressed that problem.